`checkDependencies()` in Anthropic Sandbox Runtime (srt) checks the installed bubblewrap by running `bwrap --version`. It does so once for each path of `bwrap`, and the answer, or the fact that there was none, is kept for the life of the process. When bubblewrap is older than 0.5.0, the function returns a warning that names the version it found. This is a warning and not a refusal.